**Replacing a hand-typed roster with a download**

Each quarter, a finance coordinator at a nonprofit asks which employees hold which Claude seats. Omar, the admin, has been answering by scrolling through the member list and retyping names into a spreadsheet.

Claude Team and Enterprise plans include a member data export that does this for him. Admins and above can open organization settings and click the "Export CSV" button at the top of the Members section. A CSV file then downloads to their device.

The file covers the organization's current member list and includes details such as name, email address, role and seat type. Omar can hand it to the coordinator to reconcile seat usage. The same export is useful for auditing membership or for maintaining an external record of the team. The coordinator needs the Admin role or above to run the export personally.